Client tickets at a mobile-app agency go to an agent that writes a patch and runs the test suite. Margins are thin, and the agent uses Claude Fable 5.1 because the owner fears anything cheaper will solve fewer tickets.

Claude Opus 5.5 deserves a trial. Anthropic measured both models on its SWE-bench Pro subset, where an agent works alone on one written task and tests check the result; the scores are not comparable to the public leaderboard. Opus 5.5 at its default effort level, `medium`, solved 92.8% of tasks for $0.22 USD per solved task. Fable 5.1 at its default, `high`, solved 92.3% in a single run for $1.19 USD, so Opus 5.5 cost about a fifth as much.

The scores matched within run-to-run noise, and both models largely saturate that subset. The agency therefore compares them on its own hardest tickets too.